# Troubleshooting: the `ant` CLI is not calling Amazon Bedrock

**Symptom.** You run `ant messages create` with a Bedrock region, expecting the call to reach Claude on Amazon Bedrock's `bedrock-runtime` endpoint, but the request goes somewhere else.

**Confirm the region setting.** The latest version of the `ant` CLI targets `bedrock-runtime` when the `ANTHROPIC_BEDROCK_REGION` environment variable is set or the `--bedrock-region` flag is passed. A correct invocation looks like this:

```bash
ANTHROPIC_BEDROCK_REGION=us-west-2 ant messages create \
  --model global.anthropic.claude-opus-5-6 \
  --max-tokens 1024 \
  --message '{role: user, content: "Hello, world"}'
```

**Look for settings that win over the region.** Several settings outrank the Bedrock region and can redirect the request. Leave all of these unset:

- `ANTHROPIC_API_KEY` and `ANTHROPIC_AUTH_TOKEN`
- An `ant` profile chosen through `--profile` or `ANTHROPIC_PROFILE`
- Workload Identity Federation variables
- Settings for other cloud platforms

**Verify the fix.** Run the status command with the region setting that your real request uses:

```bash
ANTHROPIC_BEDROCK_REGION=us-west-2 ant auth status
```

The `Bedrock` row should be marked `(active)`. If it is not, go through the list of overriding settings again.

**If the destination is right but the credentials are unexpected.** For Bedrock, `ant` signs with credentials from the default AWS credential chain. The exception is `AWS_BEARER_TOKEN_BEDROCK`: the default-chain signing applies only while that variable is not set. Check whether your shell exports it.